Sofia, an editor on a newsroom desk, wants Claude to follow house style in her Slack channel and to adjust how it joins conversations. She has no admin role.

Claude Tag leaves both to channel members. She can set channel instructions from the **Configure** link in any Claude reply, and she can change the channel's **How Claude participates** setting. She loses both when the **Channel member edits** setting on the scope (the level the settings apply to) is **Block**. Owners can still change them, and so can channel managers, the people delegated to configure a channel, in their assigned channels.

The default model has a shortcut: asking Claude in a thread. That route is open to Owners, channel managers, and members alike unless **Channel member edits** is **Block**. Setting the model from the Configure page needs an Owner or the channel's manager.